**Q: I'm new to fintech. Surely banks all run roughly the same compliance checks, so a company like Parcha could build one workflow and reuse it everywhere?**

That belief is mistaken, according to Anthropic's case study on Parcha. Every financial institution needs to monitor transactions and conduct customer due diligence, but each one does it differently. Under traditional approaches, engineering teams built rigid workflows for specific customers, and those workflows were nearly impossible to adapt for anyone else. Parcha, which sells AI compliance tools to banks and fintechs, had already spent two years developing its own workflow engine. It still needed that engine to work more naturally and flexibly across its entire customer base, and the case study presents this as the problem that Parcha addressed with the Claude Agent SDK.